**Annotated file: a client factory for the Claude API PHP SDK**

Below is a factory that puts three client-wide settings into one `requestOptions:` array. It is written for an API key that isn't scoped to one workspace.

```php
use Anthropic\Client;
use GuzzleHttp\Client as GuzzleClient;
use Psr\Http\Message\RequestInterface;
use Psr\Http\Message\ResponseInterface;

function makeClient(): Client
{
    $workspaceMiddleware = function (RequestInterface $request, callable $next): ResponseInterface {
        if (!$request->hasHeader('anthropic-workspace-id')) {              // A
            $request = $request->withHeader('anthropic-workspace-id', 'wrkspc_...');
        }

        return $next($request);
    };

    return new Client(requestOptions: [                                    // B
        'transporter' => new GuzzleClient(['timeout' => 5.0]),             // C
        'maxRetries' => 2,                                                 // D
        'middleware' => [$workspaceMiddleware],
    ]);
}
```

**A.** The middleware, a function that handles each request before it is sent, supplies `anthropic-workspace-id` only when that header is absent.

**B.** Neither `timeout:` nor `maxRetries:` is an argument of the `Client` constructor. Both names are options inside `requestOptions:`.

**C.** The 5-second limit is given to Guzzle, the HTTP client. The SDK's own `'timeout'` option isn't enforced, so setting only that option would leave calls without the intended limit.

**D.** Two retries is the default, written out here so that readers can see it.

Callers can depart from these settings one request at a time. `create()` and the other methods accept their own `requestOptions:`, so a single call can pass `requestOptions: ['maxRetries' => 1]`. For the workspace, a call passes `workspaceID:` to `create()`, and that value beats the header from the middleware. An application without the middleware would pass `workspaceID:` on each `create()` call.